**When a patch advisor hasn't heard of a recent flaw**

A patch prioritization service asks Claude Mythos 5 about a vulnerability disclosed in April 2026, and the answer shows no awareness of it. The developer is puzzled, since the model was released on June 9, 2026.

Release date and knowledge date are separate things. Claude Mythos 5, offered to organizations verified through Anthropic's verification programs, has a reliable knowledge cutoff of January 2026. That term means the date through which a model's knowledge is most extensive and reliable. Its training data cutoff is also January 2026, so both dates fall several months before the release.

An April 2026 disclosure comes after both cutoffs. The service should include the advisory text in the request itself, where the 1M-token context window of Claude Mythos 5 leaves plenty of room, and treat January 2026 as the boundary for what the model knows unaided.